No amount of planning removes every unconsidered issue, in the view of Thariq Shihipar of Anthropic, who calls such issues unknown unknowns. An agent may run into an edge case in the code and have to change its approach partway through. So that those choices can inform the next attempt, he has Claude Code log its decisions in a temporary file. "A field guide to Claude Fable 5: Finding your unknowns" (July 6, 2026) names it "implementation-notes.md", with .html as an alternative format.